An Enterprise Frontier Safeguards (EFS) rollout on Claude Models on Google Cloud (Anthropic managed) starts with a planning step, because some setup choices for this beta feature can't be undone. The plan settles three questions. First, which workspaces will use EFS? Second, which cloud account and region will hold the Google Cloud Storage bucket? Third, who will do the work? The people needed are a cloud admin, an Organization Admin and the reviewers who will review Safety Cases afterward.